**Idle** is a session label in the console of a self-hosted Claude Managed Agents server, and it can appear during an agent pause. The console may mark the agent itself as **Pausing…** or **Paused** while showing that agent's sessions as **Idle**. Seeing **Idle** on the sessions therefore doesn't mean that the agent is unpaused.